After a long meeting with a tenant, Leila has two things in her notebook: what the client told her, and a page of reasoning about which legal defenses might apply. She would like to paste all of it into one record and be done.

Only the first part fits. The `/client-comms-log` skill, in the legal-clinic plugin of Anthropic's claude-for-legal GitHub repository, does not store substantive legal analysis. The log is a communication record, meant for "facts of contact, not legal strategy." Analysis lives in the case's intake, memo and status files.

Leila's log entry therefore records the date, the direction, the medium `in-person`, who took part, the length of the meeting, a summary of 2-4 sentences, and the action items each side owes. Her reasoning about defenses goes to one of those other files. The log is designed to be light, with a short entry after every contact.